Daniel's agent inspects build logs all day, and he wants old log dumps removed while several tool outputs stay in place. His first draft expressed every setting in tokens, including how much to retain.

Tool-result clearing in the Claude API, the `clear_tool_uses_20250919` edit, uses two different units. The `keep` setting is a count of tool uses, and the `clear_at_least` setting is an amount of input tokens. The Claude Cookbook's demo (March 20, 2026) keeps 6 tool uses and sets `clear_at_least` to 30,000 input tokens, written in Python as an entry of `context_management["edits"]`:

```python
{
    "type": "clear_tool_uses_20250919",
    "trigger": {"type": "input_tokens", "value": 200_000},
    "keep": {"type": "tool_uses", "value": 6},
    "clear_at_least": {"type": "input_tokens", "value": 30_000},
    "exclude_tools": ["memory"],
}
```

That request passed the betas `context-management-2025-06-27` and `compact-2026-01-12`. The figures were tuned for a demo, and cleared results must be re-fetched if the agent needs them again.